In a Zoom Meeting SDK Web app, event handlers are registered at the very beginning, together with SDK initialization. Authentication of the SDK session or token comes second. Only then does the app join or start the meeting or webinar, using credentials that fit the participant's role, and after that it handles in-meeting events and updates to network and media state. This four-stage sequence is the lifecycle order that the Zoom plugin for Claude records in its Meeting SDK Web 5-Minute Preflight Runbook.